The MCP tunnel in Claude Enterprise relies on three protection layers. The outbound connection is TLS from the tunnel client, authenticated with a connect token, and it keeps clients that lack a valid token from receiving the tunnel's requests. The TLS session encrypts traffic from Anthropic to the organization's proxy, so networks and systems in between can't read or change MCP payloads. OAuth sign-in on each MCP server blocks unauthorized tool use by traffic that has arrived at the server. Anthropic also restricts tunnel access, which shuts out callers on the internet.